Does the organization have a zero data retention (ZDR) arrangement? Is there existing code to move? These two questions determine what to read before switching to Claude Fable 5.2, Claude Mythos 5.2, or Claude Opus 5.6. A yes to the first means looking up the model's data retention requirements prior to any use. A yes to the second means consulting the migration guides for that model's breaking changes before the code moves.